**How to add, find and remove a skill with the Claude API beta**

A developer who wants a new skill sends POST to `/v1/skills`, and one who wants to see existing skills sends GET to that same path. Looking at or removing a particular skill requires its `skill_id` in the URL:

```
GET    /v1/skills/{skill_id}
DELETE /v1/skills/{skill_id}
```

Anthropic's Claude API beta reference calls these operations Create Skill, List Skills, Get Skill and Delete Skill respectively.